**`image` blocks for stored JPEG, PNG, GIF and WebP files**

`image` is the Claude Messages API block type for pictures kept in the Files API. It covers four MIME types, `image/jpeg`, `image/png`, `image/gif` and `image/webp`, and is used for image analysis and visual tasks. These files don't go in a `document` block. Inside `source`, `"type": "file"` sits next to the `file_id`.

```json
{
  "type": "image",
  "source": {
    "type": "file",
    "file_id": "file_011CPMxVD3fHLUhvTqtsQA5w"
  }
}
```